A request made up solely of `user.interrupt` events does not try to start a session's sandbox in the beta Bedrock API of the Claude Platform. Any other batch of events sent to a session does make that attempt whenever no sandbox is running. The endpoint with this rule is `POST /anthropic/v1/sessions/{session_id}/events`, and its name in the API reference is Send Events.